To get the newest signed commitment to your Access Transparency transparency log (beta), request `GET /checkpoint`, and fetch the keys that verify it from `GET /keys`. Proof that a single event is in the log comes from `GET /inclusion`, while proof linking a checkpoint you saved to the latest one comes from `GET /consistency`. Raw Merkle hashes arrive as tiles from `GET /tile/{level}/{index}`, and leaf bytes arrive as entry bundles from `GET /tile/entries/{index}`. All six paths are read-only and extend `https://api.anthropic.com/v1/compliance/transparency_log/`.